**Q: I run a university research group. Is it true that academic labs can get the Claude Team plan for research labs?**

Yes. Anthropic's Claude for Life Science Teams page states: "The Team plan for research labs is now available for nonprofits and academic institutions." Those are the two kinds of organization Anthropic names for this offering, so it covers academic institutions as well as nonprofits. Anthropic describes the Claude Team plan in general as being for collaboration across organizations, and notes that its prices and plans are subject to change at its discretion.